When Anthropic has verified the identity of a plugin's developer, the Claude marketplace can show this through the Verified developer tier. One plugin that carries this tier is a collection of 12 skills for Google Docs work such as briefs, meeting notes and client reports. Automations.app made it, and its marketplace name is Google Docs Skills - Automations.app.